**Do I have to dig through the error JSON myself to get the message and request ID out of a failed Claude API response in Python?**

No parsing is needed. In the latest version of the Anthropic Python SDK, `anthropic.APIStatusError` carries those values as attributes:

| Attribute | Value |
| --- | --- |
| `status_code` | the HTTP status |
| `type` | `error.type` |
| `api_message` | `error.message` |
| `error_code` | `error.details.error_code`, if any |
| `details` | `error.details`, if any |
| `request_id` | `request_id` |

After `except anthropic.APIStatusError as e:`, the message is `e.api_message` and the request ID is `e.request_id`. Don't assume that `error_code` and `details` are always filled in, because they have a value only when the response includes them. Two names differ from the JSON path you might expect: `error.message` becomes `api_message`, and the nested `error.details.error_code` is available directly as `error_code`.